**Reach of an organization token on the MCP Registry**

An MCP Registry token obtained for an organization namespace can publish, and overwrite, any server under `io.github.<org>/*`, not merely the one in the repository running the workflow. That makes it a high-value credential. In GitHub Actions, every repository writer can by default cause code to run in a job where a plain repository secret is exposed, by pushing a branch or tag. Org Owners are therefore not the only people with effective access. The registry is currently in preview.